**Same request, new Sonnet: is the default effort still `high`?**

*I never set effort in my Claude API calls because Sonnet defaults to high anyway. That still holds when I move to Claude Sonnet 5.6, right?*

No, the default changed. `high` is the default effort level on Claude Sonnet 5.5, while Claude Sonnet 5.6 defaults to `medium`. A request that leaves effort unset therefore drops from `high` to `medium` when you swap the model, and the API returns no error to tell you. Set effort explicitly if you want to stay at `high`. A given level also doesn't mean the same amount of thinking on both models, so test several levels on your own tasks before choosing one.